Months ago, Henrik wrote admin scripts that call paths under `/v1/organizations/tunnels`. They still run, but a colleague's newer code uses a shorter path, and he wonders which of them is on the right track.

The colleague is using the current interface. In the Claude API, the Tunnels API at `/v1/tunnels` supersedes the Admin API endpoints at `/v1/organizations/tunnels`. Henrik's scripts keep working because the older endpoints remain available during a migration window, which gives him time to move over.

When he ports his scripts, he calls the new paths, such as `GET /v1/tunnels/{tunnel_id}/certificates` to list a tunnel's certificates, and adds the required header `anthropic-beta: mcp-tunnels-2026-06-22`. He also notes that the Tunnels API is in research preview and may change without a deprecation period.